**Q: New to Claude Code mods. How do I get a text field that shows a prompt word, a hint, and what Enter does?**

Use the `Input` element, whose line comes from four props:

```javascript
Input({
  key: 'new-note',
  label: 'Note',
  placeholder: 'Type a note and press Enter',
  value: '',
  submitLabel: 'add',
})
```

In the terminal this draws `Note: Type a note and press Enter ⏎ add`. The `label` is the text ahead of the field, and the terminal appends `: ` to it, so leave the colon out. `placeholder` is the dim hint visible while the field has no text. `value` sets the starting text, and because it's empty here, the hint appears. `submitLabel` supplies the word after `⏎` that describes Enter's action.